**Q: What goes into an interview plan, according to the interview-prep skill in Anthropic's human-resources plugin?**

The skill, published in the GitHub repository anthropics/knowledge-work-plugins, lists four components of an interview plan: role competencies, a question bank, a scorecard and a debrief template. Role competencies are the 4-6 key competencies defined for the job, such as communication or leadership. The question bank supplies questions and follow-up probes for each competency. On the scorecard, every competency is rated on a consistent 1-4 scale. Last comes the debrief template, a structured format in which interviewers share findings and make a decision.